A freelance medical writer needs wording for how a halt to a trial gets put in writing and who receives it. The example text in Section 10.1.2 of FDA-Clinical-Protocol-Template.md, an asset of the clinical-trial-protocol skill in Anthropic's anthropics/healthcare repository, gives him a starting point to customize as needed.

It says the study "may be temporarily suspended or prematurely terminated if there is sufficient reasonable cause." The suspending or terminating party provides written notification documenting the reason. The recipients appear in angle brackets, which mark information to fill in: study participants, the investigator, the funding agency, the Investigational New Drug (IND) or Investigational Device Exemption (IDE) sponsor, and regulatory authorities. The text adds that participants will be contacted, as applicable, and told of changes to the study visit schedule. He replaces the bracketed list with the recipients that fit his client's trial.